**I assumed an MCP root is always a folder and needs a name. Is either of those true?**

Neither. In the Model Context Protocol (MCP) schema version 2026-07-28, a `Root` represents a root directory or a file that the server can operate on. Its only required field is `uri`. The `name` field is an optional human-readable identifier, which may be useful for display or for referring to the root elsewhere in the application, and `_meta` is optional too. A named directory root looks like this:

```json
{
  "uri": "file:///home/user/projects/myproject",
  "name": "My Project"
}
```

`Root` is deprecated as of protocol version 2026-07-28 and remains in the specification for at least twelve months.